**One loud failure and one quiet one after upgrading computer use**

Two bugs tend to hide in executor code carried over from `computer_20251124` or `computer_20250124`. The loud one is a rejected request: a screenshot or zoom image beyond the model's image limits is refused, not shrunk. Fix it by resizing before you return the image, and keep converting the coordinates Claude sends back to screen space. The quiet one is a key pressed once when Claude asked for, say, 10 presses, because the handler discarded a field it did not know. That field is `repeat`, optional and valid from 1 to 100, on the `key` member of `computer_toolset_20260801`.